`StreamEvent` is the message type that the Python Agent SDK (`claude-agent-sdk`) uses for partial message updates during streaming. It is opt-in: your code receives it only when `ClaudeAgentOptions`, the SDK's configuration object, has `include_partial_messages=True`. The class is imported from the `claude_agent_sdk.types` module.

```python
import asyncio
from claude_agent_sdk import query, ClaudeAgentOptions
from claude_agent_sdk.types import StreamEvent


async def main():
    options = ClaudeAgentOptions(include_partial_messages=True)
    async for message in query(prompt="Create a Python web server", options=options):
        if isinstance(message, StreamEvent):
            print(message.event)


asyncio.run(main())
```